The team behind a language-tutoring app wants to hand easy vocabulary turns to Claude Haiku 5.5 partway through a lesson. Lessons begin on several different models, and the team needs to know which ones leave reasoning that the cheaper model can still use.

Each `thinking` block carries a `signature` recording which model produced it, and the Claude API feeds a replayed block to the current model only if that model reads the producer's blocks. Claude Haiku 5.5 accepts thinking from Claude Sonnet 5, Claude Opus 4.8, Claude Haiku 4.5 and earlier models. It can't use thinking from Claude Opus 5, Claude Opus 5.5, Claude Sonnet 5.5, or any Claude Fable or Claude Mythos model.

A lesson started on Claude Sonnet 5 therefore carries its reasoning into Claude Haiku 5.5. One started on Claude Sonnet 5.5 does not: the request succeeds, but those blocks are left out of that call.